**`bedrock-mantle` vs `bedrock-runtime` from C#: same client class?**

Same package, different classes. Both clients for Claude on Amazon Bedrock ship in `Anthropic.Bedrock`, a NuGet package of the Anthropic C# SDK, and the endpoint you call decides which one you construct.

* On `bedrock-runtime`, which serves the `InvokeModel` API, the class is `AnthropicBedrockClient`. Give it `AnthropicBedrockCredentialsHelper.FromEnv()`, or supply explicit credentials.
* On `bedrock-mantle`, the class is `AnthropicBedrockMantleClient`. Its config object is `MantleAwsClientOptions`, and passing one is optional.

So code written for `InvokeModel` uses `AnthropicBedrockClient`, while code that targets `bedrock-mantle` uses the client with `Mantle` in its name.